# Four mistaken beliefs about the MCP connector

Each belief below concerns the MCP connector, the beta Messages API feature that links Claude to remote Model Context Protocol (MCP) servers. An MCPToolset is the `"type": "mcp_toolset"` object in `tools` that configures a server's tools.

**"A toolset with no settings exposes nothing."** The reverse holds. This entry, which has neither `default_config` nor `configs`, turns on every tool the server offers:

```json
{"type": "mcp_toolset", "mcp_server_name": "example-mcp"}
```

It is also the correct conversion for a server written for the deprecated `mcp-client-2025-04-04` version that carried no `tool_configuration` at all.

**"An old `enabled: true` always stays `true`."** An allowlist breaks that rule. Where the deprecated object read `"enabled": true, "allowed_tools": ["tool1", "tool2"]`, the MCPToolset needs `"default_config": {"enabled": false}` together with `"configs": {"tool1": {"enabled": true}, "tool2": {"enabled": true}}`.

**"Any current beta header suits any platform."** One header has a narrower reach. `mcp-client-2026-09-15` is listed just for the Claude API and Claude Models on Google Cloud (Anthropic managed). Requests on Claude Platform on AWS or Microsoft Foundry should carry `mcp-client-2026-11-21` or `mcp-client-2025-11-20`.

**"A zero data retention arrangement extends to MCP traffic."** It does not. A call to `/v1/messages` that contains `mcp_servers` is ineligible for zero data retention (ZDR), and it is ineligible for HIPAA coverage too. Data exchanged with MCP servers, tool definitions and execution results included, is retained under Anthropic's standard data retention policy.